**Reference guide: the nine tools of the Jump connector for Claude**

The Jump connector lets Claude list and search meetings by date or keyword, retrieve transcript snippets and AI-generated summaries, look up contacts and meeting participants, and run semantic search (search by meaning) across meeting and document content. It provides nine tools, all with names that begin with `jump_`. The table groups them by the verb in each name.

| Verb in the name | Tools |
|---|---|
| get | `jump_get_document_content`, `jump_get_meeting_content` |
| list | `jump_list_documents`, `jump_list_meetings_beta` |
| search | `jump_search_jump_contact`, `jump_search_meeting_participants`, `jump_search_meetings` |
| semantic search | `jump_semantic_document_search`, `jump_semantic_meeting_search` |

That makes two get tools, two list tools, three search tools and two semantic search tools.

The same names can be sorted by subject. Three refer to documents: `jump_list_documents`, `jump_get_document_content` and `jump_semantic_document_search`. Four refer to meetings themselves: `jump_list_meetings_beta`, `jump_search_meetings`, `jump_get_meeting_content` and `jump_semantic_meeting_search`. The remaining two refer to people: `jump_search_jump_contact` and `jump_search_meeting_participants`.

No tool name contains a verb such as create, update or delete. This matches how the connector works, because Claude's access through it is read-only and nothing in Jump is created, changed or deleted. The tools reach meeting data, contacts and documents only within the user's authenticated Jump account, and that data is what the user already sees in Jump.